Priya, chief of staff at a solar installation firm, is preparing a leadership briefing. She needs to see current staff, open positions and events recorded in Workable, and her questions are about the organisation rather than individual applicants. Her concern is that an AI connection to a hiring system might reach candidates only.

The tool list for the Workable MCP server shows a wider reach. This server is what the Workable plugin on the Claude marketplace uses to connect an AI assistant directly to Workable. For employee data it lists `get_employees` and `get_employee`. Events have the pair `get_events` and `get_event`, and jobs have `get_jobs` and `get_job`, each in a plural and a singular form. Account data is covered by `get_account_custom_attributes`. The marketplace listing also says users can access employee and HR data without leaving their AI interface, which is the access Priya's briefing calls for.